The `notifications` parameter of a Model Context Protocol (MCP) `subscriptions/listen` request, version 2026-07-28, can combine a boolean opt-in with a list of resource URIs. In the filter below, `toolsListChanged` asks for `notifications/tools/list_changed`, and `resourceSubscriptions` asks for `notifications/resources/updated` for the single file `file:///project/config.json`. Prompt list and resource list changes are not requested, so the server must not send them on this stream.

```json
"notifications": {
  "toolsListChanged": true,
  "resourceSubscriptions": ["file:///project/config.json"]
}
```